**Q: I administer Claude Desktop for a team that uses a third-party provider. I put `CLAUDE_CODE_AUTO_MODE_MODEL` in managed settings, and the `claude` command on my machine reports 2.1.323. Is it working now?**

Not necessarily. Claude Code 2.1.323 (November 12, 2026) added support for `CLAUDE_CODE_AUTO_MODE_MODEL` in managed settings (the settings an organization controls for its users) for Claude Desktop sessions on third-party providers, so your placement and setup match the feature. The release attached a condition, though: the support takes effect only once Claude Desktop includes that version of Claude Code. What counts is the version included in Claude Desktop. Until Claude Desktop includes 2.1.323, the managed setting does not take effect for those sessions.